The expectation that an AI model and its agent harness (the layer that orchestrates the agent's work) would be coupled was one reason behind Greptile's choice of SDK. Greptile, which builds AI agents for pull request review, also judged Anthropic's models to be the best, in the opinion of CEO Daksh Gupta. He described this as a really big advantage for Anthropic's SDK. As Anthropic's case study recounts, that view was reflected in the company's decision to build on the Claude Agent SDK.